# Worked example: following one spreadsheet through a Cowork task

Priya is on a Max plan, and her Claude message box has no separate **Chat** and **Cowork** options, so tasks she starts in a conversation run in the cloud. Her laptop has a folder named `Garden` holding forty files, which she has connected through Claude Desktop. She asks Claude to chart the harvest totals in `harvest.xlsx`.

**Reaching the folder.** `Garden` never leaves the laptop. Claude can get to it because Priya connected it and the desktop app is open. Her unconnected `Photos` folder is outside this folder access. That limit doesn't extend to computer use, desktop extensions, or local MCP servers, none of which she uses here.

**Getting the file.** The task needs the spreadsheet in the cloud, so Claude fetches a copy of `harvest.xlsx`. The thirty-nine files that the task doesn't need are not fetched.

**Closing the app.** Priya quits Claude Desktop and later thinks of a second spreadsheet to add. The task keeps running, but Claude can't reach that file until the app is open again.

**Deleting the session.** When she has her chart, she deletes the session. On Pro, Max, and Ultra plans, the copies Claude fetched are deleted along with it, in line with Anthropic's data retention practices. That covers the cloud copy of `harvest.xlsx`.

**Checking model improvement.** Whether this conversation is used to improve Claude is a separate matter. On those same three plans it follows the **Help improve our AI models** setting, which Priya finds in **Settings > Privacy**.